A support operations lead at a furniture retailer hears that the help-center assistant "sometimes gets it wrong." Nobody can say whether it fetches the wrong articles or writes poor replies from the right ones.

The evaluation setup in the Claude Cookbook's guide to retrieval augmented generation (RAG), published July 2, 2024, separates those two problems. RAG means fetching relevant passages, called chunks, from a knowledge base and giving them to Claude before it answers. The guide scores such a system on five metrics. Four cover retrieval: Precision, Recall, F1 Score and Mean Reciprocal Rank (MRR). The fifth, End-to-End Accuracy, covers the whole pipeline from retrieval through answer generation.

The lead can ask the engineers to report all five numbers, so that the search step and the full system are measured independently. These evaluations can take a while to run and may hit rate limits depending on usage tier.